# How to switch a Helm install of a Claude Enterprise MCP tunnel to a new connect token Secret

These steps apply when you create the Kubernetes Secret for the connect token yourself. The connect token is the credential the tunnel client reads at startup. Commands assume the install name `mcp-tunnel` and `values.yaml`; replace `mcp-tunnel` if your install has another name. Argo CD and `kubectl apply` users, including Kustomize users, follow the same steps where their tool has no instructions of its own.

**1. Create a new Secret.** The token goes under the key `connect-token`:

```bash
(
  printf 'Connect token: '; read -rs TOKEN; echo
  [ -n "$TOKEN" ] && printf %s "$TOKEN" |
    kubectl -n mcp-tunnel create secret generic "tunnel-connect-$(date +%Y%m%d%H%M)" \
      --from-file=connect-token=/dev/stdin
)
```

The name of the new Secret appears in the `kubectl` output.

**2. Point the install at it.** Note the name currently held in `tunnel.connectTokenSecret`, then replace it with the new name. Apply the change and wait for two conditions: every old pod has gone, and every new pod is Ready, which means connected to Anthropic. Should the new pods fail to reach Ready, leave the old token active, restore the old name, and apply again.

**3. Verify what the pods read.**

```bash
kubectl -n mcp-tunnel get pods -l app.kubernetes.io/instance=mcp-tunnel,app.kubernetes.io/component=gateway \
  -o jsonpath='{..env[?(@.name=="TUNNEL_TOKEN")].valueFrom.secretKeyRef.name}'
```

The output lists the connect token Secret used by each pod. Proceed only when the new name is the sole name shown. Any other result, such as the old name appearing beside the new one, means you stop here.